**Four Messages API request options and their eligibility**

*`inference_geo`, `effort`, fast mode, system messages mid-chat. ZDR? HIPAA?*

Yes to both, for all four, on the Claude Messages API (`/v1/messages`). ZDR here means zero data retention under Legacy ZDR or the beta Enterprise Frontier Safeguards ZDR.

- `inference_geo` is the data residency option.
- `effort` is fully eligible.
- `speed: "fast"` selects fast mode: the same endpoint with faster inference, and ZDR applies regardless of the speed setting.
- `role: "system"` messages placed mid-conversation flow through the standard inference path, with nothing stored server-side after the response.

These ratings don't extend to Claude Managed Agents, where no feature is eligible for Legacy ZDR or HIPAA readiness, apart from self-hosted Managed Agents under Legacy ZDR.